# Encrypted and Unencrypted Hardware Buddy Devices Compared

A maker who builds a device for the Hardware Buddy BLE protocol, which the Claude desktop apps speak over Bluetooth LE, chooses whether the link is encrypted. The desktop app works with both kinds of device and will connect either way, so the differences lie in what the user sees and in who can read the traffic.

| | Device requiring LE Secure Connections bonding | Device that doesn't bond |
| --- | --- | --- |
| Desktop app connects | Yes | Yes |
| Link | AES-CCM-encrypted once paired | Unencrypted |
| `sec` in the status ack's `data` | `true` once the link is encrypted | `false` or omitted |

**Exposure.** Transcript snippets and tool-call hints flow over the link. On an unencrypted device they can be sniffed by anyone in radio range who has a cheap nRF dongle.

**Pairing.** With bonding required, the first GATT access (the first use of the device's BLE characteristics) triggers pairing in the operating system. The device displays a 6-digit passkey, and the desktop prompts the user for it. From that point the link is encrypted with AES-CCM. Later reconnects reuse the stored long-term key (LTK), so the user isn't prompted again.

**Reporting.** The device states which case applies in its answer to the desktop's `{"cmd":"status"}` command. A bonded device whose link is encrypted can reply like this, leaving out fields that it doesn't have:

```json
{
  "ack": "status",
  "ok": true,
  "data": {
    "name": "Clawd",
    "sec": true
  }
}
```